Before turning on a model policy, an engineering director at a game studio asks what happens to colleagues whose usual model isn't on the approved list. Do their sessions break?

In Claude Code, with `enforceAvailableModels` set to `true` in managed settings, the Default option moves instead. When the `availableModels` allowlist excludes the default model for a member's account type, Default switches to the first listed model that the member can use, so the order of the list matters. One case differs: an excluded Opus 5.6 or Sonnet 5.6 default switches to version 5.5, provided the list permits it.

The director should also check that `availableModels` holds at least one model every member can use. Without such an entry, and with the default prefix matching, a member who uses Default can run a model outside the list.